**Once a call shows as closed, it's dead for good, right? I'd like to use that to block a risky command.**

Not everywhere. In Claude Managed Agents with async tools (beta), a closed call is one for which the server has written an error result. If you use a self-hosted sandbox, a worker can still run such a call, for instance the next time it claims the session. A closed call therefore isn't a dependable way to prevent an action there.

As for your own side, answering a call after the server closed it changes nothing about that call. The thread may still move to `running` and then go idle again, so don't read that status change as proof that your answer took effect.